**Q: New to Terraform here. After I create a vault with Anthropic's provider, what information can I read back from it?**

Four read-only attributes are available on the `anthropic_beta_vault` resource of the Anthropic Terraform provider, and all four are Strings. Read-only means you can read these values but cannot set them in your configuration. `id` is the vault's unique ID, in the form `vlt_...`. `created_at` and `updated_at` are timestamps in RFC 3339 format. `archived_at` records when the vault was archived, and it is null if the vault is not archived. The vault itself is the store of credentials that agents use during sessions, and its name comes from the `display_name` argument that you set.